**Briefing: Google Analytics by Markifact**

Google Analytics by Markifact is a plugin in the Claude marketplace for reporting on and configuring Google Analytics from inside Claude. Markifact makes it, and the marketplace files it under two categories, Marketing and Websites.

The listing describes two kinds of work, both carried out by what it calls Markifact's Google Analytics MCP. The first kind reads and checks data in Google Analytics 4, usually shortened to GA4. According to the listing, the MCP pulls four types of GA4 report: traffic, conversion, funnel and real-time. It also audits tracking.

The second kind of work alters the GA4 setup. Here the listing names key events, custom dimensions, audiences and property settings as things the MCP manages. One condition is attached to all of these edits, and the listing states it in a single sentence: "Every change waits for your approval."

On the question of who stands behind the plugin, the marketplace shows a developer tier of Verified. The marketplace explains the label this way: Verified plugins come from developers whose identity Anthropic has verified. The label is therefore a statement about the identity of the developer, Markifact. The reporting, auditing and configuration abilities described above are claims made in the plugin's listing.